Whichever token an Azure Kubernetes Service (AKS) pod shows to Anthropic determines which issuer you register for Claude API Workload Identity Federation. A token issued by Microsoft Entra calls for the Entra tenant as issuer, and the pod gets such a token through an extra exchange: this is Entra Workload Identity. The service account token that Kubernetes projects into the pod can also go to Anthropic unchanged, with no Entra step. The issuer is then the cluster's own OIDC issuer, and the flow is called WIF with Kubernetes.